`RNZoomSDK` is the native module layer of the Zoom Meeting SDK for React Native. It is written in Objective-C on iOS and in Java on Android. The architecture notes of the partner-built Zoom plugin for Claude, in the anthropics/knowledge-work-plugins repository, list it third of four layers: after the JS API layer and the context/hook layer, and before the Zoom native SDK layer, which is MobileRTC on iOS and ZoomSDK on Android.